**Q: Any way to run JavaScript on the page from the claude-quickstarts browser-use-demo tool? And what comes back?**

Use the `execute_js` action, which was added to the demo's browser tool in `browser_use_demo/tools/browser.py` on 12/19/25. It executes JavaScript code in the page context by way of Playwright's `page.evaluate()` API. The value returned is the result of the last expression in the code. The browser-use-demo, which lives in the anthropics/claude-quickstarts repository and is a reference implementation for browser automation with Claude using Playwright, gained its `hover` action on the same date.